Repository skills in Claude Managed Agents, which load from `.claude/skills` in a mounted GitHub repository, coexist with skills attached through the agent's `skills` array. A shared name does not cause one to replace the other. When a repository skill has the same name as an attached skill, or as a skill from another mounted repository, both stay available, and each is announced to the agent with its own path.